Priya's language-learning app relies on its HTTP library to retry failures, yet some calls to `auth.claude.com` fail once with an odd body and never go out again.

In the Claude Platform OAuth beta, the pushed authorization request (PAR) and token endpoints can respond without a string `error`. An HTTP client's automatic retries might not run for such a response, so Priya must send each retry from her own code. She applies the first rule that fits:

1. On a refresh, follow the refresh-failure procedure, whatever the status.
2. On `501`, Anthropic has turned the endpoint off. Don't retry.
3. On `429` or `5xx`, retry with backoff, waiting at least as long as any `retry-after` header says.
4. Any other status is a fault in the request.

Order matters: `501` is a `5xx` status, so her code must check it before the general retry rule.